**Which values survive redaction in `managed_settings.settings`? Specifically `model` and the proxy ports.**

Neither survives. In Claude Code's `managed_settings.settings` attribute, added to the `claude_code.managed_settings_resolved` event when `OTEL_LOG_MANAGED_SETTINGS=1` (v2.1.274 or later), three kinds of value pass through unchanged: Booleans, numbers, and strings the schema limits to a fixed set of options, like `permissions.defaultMode`.

Two settings are exceptions. `sandbox.network.httpProxyPort` and `sandbox.network.socksProxyPort` both appear as `"[REDACTED]"`.

All remaining strings are replaced with `"[REDACTED]"` as well. That includes `model`, `apiKeyHelper`, each `env` value, each URL and each command.